Mei wants a duplicate of her Claude Code conversation to attempt a risky rewrite while she continues in the original. She fears both will edit the same files, so she has been cloning the repository into a second folder first.

When she runs `/fork`, which copies the conversation into a new background session, Claude Code instructs the copy to create a worktree of its own, a separate working copy of the repository, before making code changes.

```
/fork try rewriting the parser as a state machine
```

The exception is a copy that edits in place, which does not receive that instruction. The isolation instruction also requires Claude Code v2.1.221 or later, so Mei checks her version before dropping the manual clone. With agent view turned off, `/fork` starts a forked subagent instead.